Leaving Claude Code agent view, the research-preview `claude agents` screen, can be done with three keys. Pressing `Ctrl+C` twice exits; a single press empties the input, or clears the selection if text on screen is selected. From Claude Code v2.1.311, a double `Ctrl+D` on an empty dispatch input exits as well. The third key, `Esc`, also closes the peek panel and clears the input, which needs two presses for a prompt from v2.1.323, while vim editor mode makes it switch INSERT to NORMAL and keep the text. After arriving by backgrounding a conversation with `←`, the last `Esc` takes you back to that conversation rather than exiting.